Having a Windows message loop is not enough if it runs on a different thread from the Zoom Video SDK calls. Suppose a `std::thread` worker calls `sdk->joinSession(context)` while `main()` loops on `GetMessage`. The callbacks belong to the worker, so the main thread's loop does nothing for them. Message processing has to happen on the thread that makes the SDK calls. The Zoom plugin's guide `windows-message-loop.md` labels this error "Mistake 2: Message Loop in Wrong Thread".